"Company context", in the Common Room plugin's contact-research skill, means what the user's company sells and who it sells to, which the skill calls its ICP. Claude is told to load it only when a step uses it, for fit, ICP or positioning, and to leave it out of plain lookups. The first place to look is `Me.company`, which gives the company's name, domains and a summary. If that is empty, Claude looks the company up as an Organization and then searches the web. When neither helps, it asks the user, once per session.